# Acceptance checklist: verifying a newly issued Amazon Bedrock bearer token

A bearer token replaces AWS credentials when calling Claude on `bedrock-runtime`. Work through these checks before handing one to application code.

**1. Clear competing settings.** Unset `ANTHROPIC_API_KEY`, `ANTHROPIC_AUTH_TOKEN`, any `ant` profile, Workload Identity Federation variables and settings for other cloud platforms. In the `ant` CLI they outrank the region and can route the request elsewhere.

**2. Send one request from the shell.** `ant` takes the token from `AWS_BEARER_TOKEN_BEDROCK`. Claude Opus 5.6 is a Covered Model, so meet its data retention requirement beforehand.

```bash
AWS_BEARER_TOKEN_BEDROCK="your-bearer-token" \
  ANTHROPIC_BEDROCK_REGION=us-west-2 \
  ant messages create \
    --model us.anthropic.claude-opus-5-6 \
    --max-tokens 1024 \
    --message '{role: user, content: "Hello!"}'
```

**3. Choose how the SDK receives the token.** Anthropic's SDKs read the same variable when resolving credentials from the environment, or a client can be given the token directly.

**4. Test the Go service.** It imports `github.com/anthropics/anthropic-sdk-go`, that module's `bedrock` subpackage and `github.com/aws/aws-sdk-go-v2/aws`.

```go
cfg := aws.Config{
	Region:                  "us-west-2",
	BearerAuthTokenProvider: bedrock.NewStaticBearerTokenProvider("your-bearer-token"),
}
client := anthropic.NewClient(bedrock.WithConfig(cfg))

message, err := client.Messages.New(context.TODO(), anthropic.MessageNewParams{
	Model:     "us.anthropic.claude-opus-4-6-v1",
	MaxTokens: 1024,
	Messages: []anthropic.MessageParam{
		anthropic.NewUserMessage(anthropic.NewTextBlock("Hello!")),
	},
})
if err != nil {
	panic(err)
}
fmt.Println(message.Content[0].Text)
```

**5. Test the C# service.** Token and region again travel in one object: `new AnthropicBedrockClient(new AnthropicBedrockApiTokenCredentials { BearerToken = "your-bearer-token", Region = "us-west-2" })`.

**6. Pin SDK versions.** Claude Opus 4.6 and other models numbered 4.6 or lower don't support API version `2026-10-21` on Bedrock and can return a 400 error, so use the last major SDK version before it.